**Background sessions in directories Claude Code hasn't been told to trust**

Claude Code won't launch or relaunch a background session in an untrusted directory when it has no way to display the workspace trust dialog and ask for your approval. Granting trust separately solves this: open the named directory, run `claude` there once, accept the prompt, and repeat the command that failed. The error that signals this situation reads:

```text
Workspace not trusted. Run `claude` in /path/to/project once and accept the trust prompt, then retry.
```